**Safety Case and Transcript storage is missing from my Data retention page**

*New here. I picked the Enterprise Frontier Safeguards card for my workspace, and the setting a colleague told me to change just isn't there. Did I miss a toggle?*

When the **Enterprise Frontier Safeguards** card is selected on a Claude Platform workspace's Data retention page and **Safety Case and Transcript storage** still doesn't appear, contact your Anthropic account team.

For background, EFS is in beta, and this setting chooses the customer-owned bucket that receives the workspace's Transcripts and Safety Cases. Once the page does show it, select the same bucket there as under **Sealed Safety Data storage**, provided that the bucket's role names start with `anthropic-efs-<RoleDigest>-`.